**Q: My client sets the `task` parameter on `CallToolRequest` to ask for async execution, and a `2026-06-30` MCP server acts as if it weren't there. How do I force a task?**

That opt-in belonged to the experimental `2025-11-25` tasks feature. In the Model Context Protocol Tasks extension (SEP-2663, created 2026-04-27) under protocol version `2026-06-30`, the `task` parameter on `CallToolRequest` is removed. Servers MUST ignore it and treat the field as unknown, and they must not use it as an opt-in to tasks.

Task creation in the extension is server-directed. Your client signals support by including `io.modelcontextprotocol/tasks` in its per-request capabilities, and the server decides for each request whether to return a task or a standard `CallToolResult`.